Forty citations sit in a draft launch memo, and the associate assigned to check them has one afternoon. If every citation carried the same warning, she couldn't tell where to begin.

The launch-review skill in the product-legal plugin of Anthropic's claude-for-legal repository is written to avoid that. It tells Claude to tag every citation in a review with its source. Citations that come from model knowledge are sorted into three tiers rather than given one blanket "verify" tag:

- `[settled]` for stable, well-known statutory and regulatory references
- `[verify]` for items such as agency guidance, case holdings and effective dates
- `[verify-pinpoint]` for subsection letters, volume/page numbers and paragraph numbers

The skill's reasoning is that tiering surfaces the real verification work, since "a reader who verifies everything verifies nothing." It also says never to strip or collapse the tags, so the associate can order her checking by tier.